A bicycle manufacturer and a lead-generation agency both license the same sales-email assistant, which calls the Claude API through the vendor's single organization. The manufacturer asks the vendor what happens to its service if the agency's requests break Anthropic's rules.

The answer depends on whether the vendor uses user profiles, the Claude Platform feature that lets Anthropic tell end customers' requests apart. The vendor creates one profile for the manufacturer and another for the agency, then sends each company's profile ID on that company's requests. If the agency's requests lead to a safety enforcement action, such as a restriction or a ban, the action can apply to the agency's user profile rather than to the vendor's entire organization. When it does, the manufacturer's requests are unaffected. The vendor should keep the word "can" in its reply to the manufacturer, because that scoping is possible rather than promised.